**What Claude must be able to fetch from the authorization server's host**

Once Claude learns which authorization server protects a remote MCP server, it needs to read that server's description of itself. Two things have to be true for this to succeed. Traffic from Anthropic's published egress range must be able to reach the host, and the host must answer at its `/.well-known/` paths with discovery metadata. A developer can meet the second condition with either standard: OpenID Connect Discovery 1.0, or authorization server metadata as defined in RFC 8414.